**Q: Do I still have to wrap every value in `otlpResourceAttributes` in quotes for Claude Desktop, even numbers?**

Not on current versions. Claude Desktop v20.10192.0 (2026-12-29) changed the `otlpResourceAttributes` managed configuration key so that its values could be numbers, `true`, or `false` without quotes. An attribute value can be written as `42` in place of `"42"`, or as `true` in place of `"true"`.

The change covered exactly those kinds of value: numbers and the two booleans. Since the unquoted forms arrived with v20.10192.0, check which version your devices run before you remove the quotes from a shared configuration.